An in-house lawyer finds that the NDA reviews Claude Cowork produces with her installed legal plugin read nothing like her department's markups. Describing the house style in words has proved hard, but she has recent examples on hand.

A plugin is a packaged set of skills, and an installed one can be customized. She opens Customize → Plugins → [Plugin name] and clicks Customize, which starts a new Cowork task. There she supplies real work samples and names the skill to change:

```
Here are our last three red-lined NDAs. Update the /nda-triage skill in this plugin so the format and tone match these.
```

The prompt gives Claude the examples to use as a base, identifies `/nda-triage` as the target, and says what should match: format and tone. Claude adapts the plugin in place.